Every morning the same complaints fill the queue of a support team lead at a home-delivery company. Her colleagues recently had Claude build customer personas from their research and support data, and she wants something the team can act on soon rather than another document to file away. She can continue that Claude conversation with a follow-up aimed at quick wins:

```
For the largest segment, pull the most common support ticket themes and show me which product changes would eliminate the top three issues.
```

Claude pulls the recurring ticket themes for the biggest customer segment and points to the product changes that would remove the top three problems. The aim is lower support volume and a better experience for the largest customer group.